`route configured` is the text in the `mcp-proxy` logs that confirms the proxy loaded its routes. In the MCP tunnels quickstart for Claude Platform (research preview), check for it with:

```bash
docker compose logs mcp-proxy | grep "route configured"
```

PowerShell users replace `grep` with `Select-String`. A single line should come back, for `echo`, the route to the sample MCP server. The containers need a few seconds to start, so repeat the command when the result is empty.